Order matters when Rust code describes a new Claude Managed Agents (beta) session. The agent ID and environment ID go in first, on the builder. A spending cap or the async tools switch comes later, on the finished parameters. The dividing line in the Anthropic Rust SDK is the `.build()` call, which turns `SessionCreateParams::builder()` into a `SessionCreateParams` that `.budget(...)` and `.async_tools(...)` are then called on.

```rust
// "500" cents, so $5. Set it now: an existing session can't gain a budget.
let cap = BetaMonetaryAmount::builder().amount("500").currency(BetaCurrency::Usd).build();
let params = SessionCreateParams::builder()
    .agent(&agent_id)
    .environment_id(&environment_id)
    .build()
    .budget(BetaManagedAgentsBudget::limit(cap));
```